**Q: My own Trello connection works, but the copy from Anthropic's small-business plugin is unauthorized in Cowork. I believe I can just leave it that way. True?**

True. Under the plugin's connector-neutrality rules, a connector is connected when the owner's own entry is live, even if the plugin's copy (`small-business:trello`) is unauthorized. Skills are told not to report it missing, not to ask you to authorize the copy, and not to send you to the Connectors tab for a tool that already works. The case differs when only the plugin copy exists and it is unauthorized. Then a skill says once that you can authorize it from the plugin's Connectors tab or add the connector to your account directly. Either works, and neither ranks above the other.